Scoring a sales call against a strict qualification framework carries two risks for an AI system: it may hallucinate details, or it may give advice so generic that nobody can act on it. Attention's Claude-based sales platform has to avoid both when it evaluates calls, according to Anthropic's case study. One framework it applies covers Metrics, Economic Buyer, Decision Criteria, Decision Process, Identify Pain and Champion, and is known by the acronym MEDDIC.